**Q: There's an achievement on my Claude profile I'd rather not display. Do I have to make the whole profile private?**

No, you can hide the achievement itself. Open your achievements, then select "Hide from your profile." Achievements are among the things other people can see when your Claude profile is public, together with your username, name, profile photo, bio, links, collections, and the artifacts you've added, and this option lets you keep the profile public without that achievement. Claude profiles are in beta on Ultra plans and aren't available in Claude Mobile. A public profile requires a Pro, Max, or Ultra plan and isn't available in all regions.